# Briefing: tracing the last change to a memory

**Subject.** The `anthropic_beta_memory` data source in the Anthropic Terraform provider reads one memory, a text document kept in a memory store. Several of its read-only attributes help establish which document was read, when it changed and who changed it.

**Which document.** `id` holds the memory's ID (`mem_...`), the same kind of value that the optional `memory_id` argument accepts. The ID stays constant when the memory's path changes, and it is what gets passed to retrieve, update or delete the memory.

**When.** `created_at` records when the memory was created, and `updated_at` records when it was last changed. Both use RFC 3339 format.

**Which version.** A memory's current content is held in a memory version, whose ID has the form `memver_...`. The `memory_version_id` attribute reports that ID. Memory versions carry no flag marking the latest one, so the way to identify the current version is to compare version IDs with `memory_version_id`.

**Who.** `updated_at` gives a time but no author. The author of the last change is found in `created_by` on the memory version that `memory_version_id` references.

**Sequence for an investigation.**

1. Read the memory by its `mem_...` ID.
2. Note `updated_at` for the time of the last change.
3. Take `memory_version_id` and find the memory version with that ID.
4. Read `created_by` on that version.